**In code review, a teammate's default branch maps any unfamiliar `enforcement_status` on a Claude Platform user profile to `unrestricted`. Feels off, but what's correct?**

Your instinct is right: the fallback is `restricted`. Anthropic can add values to the enforcement fields, which report open restrictions and bans on a user profile, and each field has its own fallback. An unrecognized `enforcement_actions[].type` is handled as `restriction`, an unrecognized `enforcement_actions[].reason` as `unspecified`, and an unrecognized `enforcement_actions[].action` as `null`. In Python, the status check could be:

```python
KNOWN_STATUSES = {"unrestricted", "restricted", "banned"}

def normalize_status(enforcement_status):
    if enforcement_status in KNOWN_STATUSES:
        return enforcement_status
    return "restricted"
```